# Decision guide: where do I make this change to a Claude directory listing?

After a connector or plugin is published in the Claude directory, its owner keeps it current from the developer portal used for submission, at claude.ai/directory/manage. Resubmitting to Anthropic is unnecessary for changes to a listed MCP server's tools or a listed plugin's files. The right place for any other change depends on whether the listing is a connector or a plugin.

**If you own a connector and want to:**

- *Add, change, or remove tools:* deploy the change to your MCP server.
- *Make the listing show the new tool names:* submit a listing edit. Tool names belong to the listing details, and a reviewer approves the edit.
- *Revise the description, categories, icon, or similar details:* use the developer portal. Certain changes are direct edits and others go through review.
- *Leave the directory:* send an email to `mcp-review@anthropic.com`.

**If you own a plugin and want to:**

- *Change the surfaces it is listed on:* open its **Settings** tab in the portal.
- *Update your contact email:* use the same tab.
- *Change your answer on whether the plugin collects or transmits user data:* this is also on **Settings**.
- *Take the listing down:* select **Delist plugin**, found in the plugin's menu and on its **Settings** tab.
- *Bring it back:* select **Relist plugin** on **Settings**, which asks the directory to restore the listing.

Removal is the point where the two types differ most: a plugin is delisted inside the portal, whereas a connector is delisted by email.